Reading data across several of a company's Claude organizations is possible with Compliance API keys created at the parent organization level, provided at least one organization under that parent is a Claude Enterprise organization. The parent organization is the entity representing the company across Claude Enterprise and Claude Platform. These cross-organization keys are made in the admin console of centralized management, which Anthropic released in beta on November 5, 2026.